Reading the content of a Messages API response without a prior check can leave an app with nothing or with half an answer, even though the HTTP status is 200. The check looks for this value:

```json
{ "stop_reason": "refusal" }
```

It is needed whenever the app calls a model that its platform lists for the feature, on Microsoft Foundry, Claude Models on Google Cloud, Claude Platform on AWS, Amazon Bedrock or Amazon Bedrock (bedrock-runtime). On all of them the status is Available. The value marks a classifier refusal, a decline by a safety check, which is always on in the Messages API.